Fatima is retiring an old development server. She removes it from the company's list of approved hosts for Claude Desktop and checks ten minutes later, but Claude Code is still running there under two accounts.

That list is the `sshHostAllowlist` key in Claude Code's managed settings, and removing a machine doesn't guarantee an immediate shutdown. Claude Desktop v3.6556.0 or later tries to end the user's SSH sessions on the removed machine, but only if Desktop is still connected to it when it reads the new list. Reading a change can take Desktop half an hour or more.

For sessions that keep running, Fatima ends the leftover processes on the machine. On Linux or macOS, she quits Desktop on the user's computers, logs in as that user, and lists them with `pgrep -fl "$HOME/.claude/remote/"`. She then runs `kill` on the Claude Code processes before the `server` helper.